**Q: After resuming, do I concatenate the partial text from before the pause with the new text?**

No stitching is needed. With Resumable Messages, the Claude API beta (header `resumption-2026-10-08`) that continues a paused turn through a resumption token, a block appears in `content` whole once it completes. It includes everything written for that block across all the requests involved.

Say the first response finishes a `thinking` block and pauses partway through a `text` block, showing `"An ind"` in `incomplete_content`. When the resuming request finishes that text block, it arrives with both the earlier output and the new output. Prepending `"An ind"` would duplicate it. Your assistant turn is the thinking block from the first response plus the full text block from the second.